# `pac:read:list_pac_accounts` in the Zoom plugin's scope reference

`pac:read:list_pac_accounts` is the granular OAuth scope that the Zoom plugin pairs with the Zoom Meeting endpoint "List a user's PAC accounts". The Zoom plugin is a partner-built Claude plugin for planning, building and debugging Zoom integrations, kept in the anthropics/knowledge-work-plugins repository. Its OAuth reference file, `granular-scopes.md`, matches each Zoom API endpoint to the scope strings that cover it. For this endpoint the file lists three forms: one with no suffix, one ending in `:admin` and one ending in `:master`.

```
pac:read:list_pac_accounts
pac:read:list_pac_accounts:admin
pac:read:list_pac_accounts:master
```